**Design note: how a client finds an MCP Server Card**

*Context.* SEP-2127 (Extensions Track, created 2026-01-21, now Final and kept as a historical record) charters MCP Server Cards. These are public, read-only metadata documents, fetched over HTTP, from which a client learns of a server's existence, its connection point, and its supported transports and protocol versions. A card helps most when it can be located before the client connects, so the way of locating it matters.

*Goals.* The mechanism has to serve autoconfiguration, domain-level discovery, reduced-latency metadata retrieval and registry integration. All four are reachable with cards that carry no primitives (tools, resources, prompts), which a later revision may add when they can be advertised safely.

*Alternative 1: DNS TXT records.* The authors looked at publishing discovery data in DNS, much as DKIM and SPF do. This approach reaches only the domain level. A server distinguished by its URL path or by its port could not be discovered this way, so the option was judged too restrictive.

*Alternative 2: HTTP headers.* A server could advertise its card's location in a response header, in the style of Link headers. The authors granted that this could work. Its cost is that the client must first send an HTTP request to the main endpoint, and that step eliminates many of the benefits of pre-connection discovery.

*Adopted approach.* A card can be hosted at any unreserved URI, and `<streamable-http-url>/server-card` is reserved as the recommended location. For automated domain-level discovery, an AI Catalog, which links to or embeds multiple cards, can be published at `/.well-known/ai-catalog.json`.